Rosa owns the Claude Enterprise organization at a logistics company. Over the past year her colleagues have accumulated dozens of plugins and skills, and before a cleanup she has been opening each one's page in turn and copying numbers into a spreadsheet.

She can skip the spreadsheet. In a Team or Enterprise organization, **Organization settings** gives one usage view across all of the organization's plugins and skills. Depending on the layout, it is the **Inventory** tab of **Plugins & skills** or the **Plugins** page, at https://claude.ai/admin-settings/skills?tab=inventory. There Rosa reads the **Users (30d)** column, which counts the distinct people who used each item in the last 30 days, or she sorts by **Most users** to put the most-used items first.

Owners and Primary Owners can open these settings, as can Enterprise members whose custom role includes viewing or managing libraries. The role labeled **Admin** doesn't include them.